# Troubleshooting: a refresh token from signing in with Claude stops working

**Applies to:** apps that use signing in with Claude (beta) with the `offline_access` scope.

**Background.** A refresh is a token request with `grant_type` set to `refresh_token` plus the app's `refresh_token`. Apps send one when they need a current ID token, for instance to confirm that the person's access hasn't ended. Sign-in has refresh rules of its own. The rules written for Linked billing connections cover billing only, so don't debug a sign-in against them.

**Cause 1: the app reused a replaced token.** Every refresh response contains a new `refresh_token`, and the previous one dies with no grace period. Look for code that fails to save the new value, or for two workers refreshing the same person in parallel. Allow one refresh at a time. Resending a replaced token is risky beyond the failed call, because it might also end your newest tokens.

**Cause 2: a response was lost.** After no response, a 429 or a 5xx, the correct move is to retry with the same `refresh_token`, pausing for at least the time in any `retry-after` header. Should the first request have completed after all, the retry gets `invalid_grant`. The fix is to sign the person in again.

**Cause 3: the person signed in again.** A newer sign-in can end earlier tokens when both sign-ins have `offline_access` and only sign-in scopes (`openid`, `email`, `profile`, `offline_access`). The older refresh token stops at the new code exchange, and the older access token follows within a few minutes. Tokens held on another device are included, so a login on a laptop can explain a failure on a phone.